**I've been handed our agent's migration to Claude Managed Agents. What comes first, and how do I know when it's safe to cut over?**

Begin with an environment. Create one that has the networking and runtimes that your agent needs. Next, port your system prompt and tool selection to an agent definition, which the server persists and versions.

The middle steps replace your loop with a session and its event stream, mount any local files that the agent reads, and move custom tool handlers into your event loop.

The final step is a test session. Run it before you point production traffic at the migrated flow. Managed Agents is in beta, and on Amazon Bedrock parts of the migration don't apply as written, so read the Bedrock-specific Managed Agents guidance first if that's your platform.